**Code review: a Ruby document assistant moving to Bedrock**

The change under review moves a Ruby service from the Claude API to Amazon Bedrock's `bedrock-runtime` endpoint. The service answers questions about product manuals. Its new client setup reads:

```ruby
require "anthropic"

client = Anthropic::BedrockClient.new(
  api_key: "your-bearer-token",
  aws_region: "us-west-2"
)

message = client.messages.create(
  model: "us.anthropic.claude-opus-4-6-v1",
  max_tokens: 1024,
  messages: [{role: "user", content: "Hello!"}]
)
```

**Authentication: approved.** In Anthropic's Ruby SDK, passing the Bedrock bearer token as `api_key:` to `Anthropic::BedrockClient.new`, with `aws_region:` beside it, is the correct form. The call to `client.messages.create` with `model:`, `max_tokens:` and `messages:` is also right.

**Document input: change the plan.** The migration notes propose uploading manuals through the Files API and pointing to diagrams by URL. Neither input source works on `bedrock-runtime`: the Files API is unsupported, and so are URL sources for images and documents. Citations are supported, so answers can still use that feature.

**Caching: change the plan.** The notes also rely on automatic prompt caching, which is the top-level `cache_control` field on a request. This endpoint doesn't support that field. Prompt caching is available here through explicit cache breakpoints, so rewrite that part to use them.

**Fallback: change the plan.** The last item is server-side fallback through the `fallbacks` parameter, which `bedrock-runtime` doesn't support either. The replacement is the client-side fallback pattern, which puts that logic in the Ruby service.